**Will a key survive offboarding?**

Removing someone from an organization, for example in an offboarding script built on the Admin API, disables some API keys and leaves others live. The departing user's personal keys cease to function, as do the keys they made in the Claude Code workspace. Workspace API keys and service account keys they created remain usable, the latter unless the service account gets archived. No single rule covers all four cases, so the property to check is the key type.